Thinking text can be missing from a Claude API response after Claude Sonnet 5 takes over a request that was refused on Claude Sonnet 5.5. In that case the retry ran with thinking switched off:

```
thinking: {"type": "disabled"}
```

This happens in server-side fallback (beta) when the original Claude Sonnet 5.5 request set its thinking type to `between_tools`. An entry in the `fallbacks` list, which holds one fallback model's settings, isn't allowed to use `between_tools` as its `thinking` type.